An organization may not have remote sessions enabled, and the Claude API beta has a dedicated error for reporting that state. The response carries HTTP status 403. A client handling it can match on the `error_code` value `remote_sessions_not_enabled`, which also appears inside the details object named `BetaRemoteSessionsNotEnabledErrorDetails`.